**Installed Claude Desktop from the .deb, x64 machine. Which packages for Cowork's local VM?**

On x64 Linux, after a direct .deb install of Claude Desktop (beta on Linux), run:

```
sudo apt install qemu-system-x86 ovmf virtiofsd
```

That command adds QEMU and the supporting packages that Claude Cowork needs for virtualization. The set `qemu-system-x86 ovmf virtiofsd` is specific to x64, and arm64 machines use a different list. People who installed Claude with `apt install` from Anthropic's repository can skip this step, because the packages arrive automatically. You also need hardware virtualization (KVM) enabled and membership in the KVM group. All of this is required only for Claude to run commands on your computer, as unified Claude runs tasks in the cloud.